**Reading guide: beta and availability labels in 2024 releases of the Anthropic Python SDK**

Older tutorials often describe a feature by the status it had when the author wrote them. Three 2024 releases of the Anthropic Python SDK show how to date such statements.

**"Generally available": the Messages API.** Version 0.16.0 (2024-02-13) marked the Messages API as generally available. The same release allowed a message response to be passed in request params. A tutorial that treats the Messages API as not yet generally available describes the period before that date.

**"No longer in private beta": Vertex.** The SDK has a client for Google Vertex, and version 0.21.0 (2024-03-19) recorded that this API had left private beta. Leaving private beta did not mean that the client was finished. A credentials argument was added in version 0.30.0 (2024-06-26), and `copy` and `with_options` followed in version 0.31.0 (2024-07-10). A Vertex example that passes credentials to the client therefore assumes 0.30.0 or later, and one that calls `with_options` assumes 0.31.0 or later.

**"Beta": prompt caching.** Version 0.34.0 (2024-08-14) introduced prompt caching as a beta and included streaming helpers for prompt caching in the same release. The beta label describes the feature as it stood in August 2024, and no release before 0.34.0 included either the beta or its helpers.

To check an old example, find the newest feature it uses and compare that feature's release with the version installed in your project.